`structured_output` is the field on the Claude Agent SDK result message that holds data validated against the developer's JSON Schema, and it is the place to read the agent's answer. The same kind of object also appears in the stream as the input of a `tool_use` block named `StructuredOutput`, but such a block may hold an attempt that failed validation. A value on a result whose `is_error` is `true` should not be used. In Python:

```python
if (
    isinstance(message, ResultMessage)
    and not message.is_error
    and message.structured_output
):
    data = message.structured_output
```